The running-tasks button was added to the activity indicator in Claude Desktop's Code sessions in v1.12603.1 (2026-06-11), and clicking it opened the Tasks panel. That release changed the Background tasks panel as well: its Bash rows could now be opened to show a command's output, including a live tail that displayed output while the command was still running.